**A customer finally answers our questions. New inquiry, or an update to the old one?**

An update. In step 3 of the bid/no-bid process in the Claude for Manufacturing `customer-inquiry-intake` skill, a customer's answer counts as new source material. It goes back through extraction carrying its own source reference, and the recommendation is re-scored on the fuller picture. The existing inquiry is revised, and a new one is never opened.

If the answer flips the recommendation, the skill tells Claude to state that plainly and explain why. Its reasoning is that a recommendation that silently reverses between two readings is worse than either version, since the estimator loses the ability to trust either one.